**One-off script to print the workspace for a Claude Opus call**

*Python SDK. I just need a minimal snippet that sends a message and shows the workspace it ran in. Which key do I export?*

Export `ANTHROPIC_API_KEY` as a key scoped to a single workspace. An Admin API key is the wrong choice here. Then call the Messages API through `with_raw_response`, which gives you access to the HTTP headers:

```python
import anthropic

client = anthropic.Anthropic()

response = client.messages.with_raw_response.create(
    model="claude-opus-5-6",
    max_tokens=1024,
    messages=[{"role": "user", "content": "Hello, Claude"}],
)
workspace_id = response.headers.get("anthropic-workspace-id")
print(f"Workspace ID: {workspace_id}")
```

The printed line looks like `Workspace ID: wrkspc_01JwQvzr7rXLA5AGx3HKfFUJ`. That value is the workspace your key resolved to, even if it happens to be the organization's default workspace.